`limit` is the optional query parameter that caps how many versions one page holds when calling List Memory Versions, the beta Amazon Bedrock endpoint for Claude Managed Agents memory stores. It accepts a number from 1 to 100, and a request that omits it gets up to 20 versions per page. One exception applies: when the request also sets `view=full` to include each version's content, a page never holds more than 20 versions.

```http
GET /anthropic/v1/memory_stores/{memory_store_id}/memory_versions?limit=100
```